**Using an AWS KMS key for a Workspace on Claude Platform on AWS**

An organization's own AWS KMS key qualifies as a Workspace's customer-managed encryption key (CMEK) on Claude Platform on AWS when it is single-Region and its Region matches the Workspace's. A key that lives in a different AWS account from the Workspace can be attached only through an update to an active Workspace. The key is identified by its ARN, which is passed as `external_key_id` in the beta Update Workspace request. Once attached, the key can't be detached or replaced.

```
POST /v1/organizations/workspaces/{workspace_id}

{ "external_key_id": "<key ARN>" }
```